**Container ID as the carrier of execution state**

The container ID carries the execution state in a multi-turn Claude Messages API conversation that uses Agent Skills. Because the next request sends `response1.container.id` in its `container` parameter, the assistant turn in `messages` can hold just the text of the earlier response, `response1`. This Anthropic Python SDK code builds such a history:

```python
messages = [
    {"role": "user", "content": "Create a sample sales dataset and analyze it"},
    {
        "role": "assistant",
        "content": "\n".join(
            block.text for block in response1.content if block.type == "text"
        ),
    },
    {"role": "user", "content": "What was the total revenue?"},
]
```